Hannah manages a small engineering team and has to approve spending before a developer tries to reproduce Claude's web-research benchmark results. She wants a rough price and duration for a trial and for a full run.

The agentic search harness in the Claude Cookbook notebook published on June 25, 2026, which runs on the Messages API and tests `claude-sonnet-5-5`, gives both estimates. Its live cells run 3 demo questions, which take roughly 5–10 minutes and a few dollars of API spend. Reproducing a full 900-question benchmark, the size of DeepSearchQA, takes a few hundred dollars and a couple of hours at moderate concurrency.

The notebook does not re-execute the full run itself. Hannah can approve the cheap demo first, then budget the full benchmark as a separate step.